**Our renewal is coming up and we'd like to keep our current mix of Chat and Chat + Claude Code seats on Claude Enterprise. Do they just roll over?**

They don't carry over. At your next contract renewal, an Enterprise plan with these legacy seat types automatically transitions to the single Enterprise seat model. Every user moves to the Enterprise seat at that point, whether they held a Chat seat or a Chat + Claude Code seat before. The new seat includes Claude Code, Cowork, Chat and more. For questions about the upcoming renewal, reach out to your Anthropic Contact or the Anthropic Sales team.